List, retrieve and delete are the management operations of the Claude Files API. They sit alongside its other functions: uploading a file to Anthropic's secure storage, referencing its `file_id` in Messages requests, and downloading files created by skills or the code execution tool. Delete matters for cleanup, since a stored file is retained until it is explicitly deleted or reaches its configured expiration.